**One cause of failed messages in the Claude add-in for Outlook**

Messages in Outlook can fail when an organization's connection through an LLM gateway, Amazon Bedrock, Google Cloud Vertex AI, or Microsoft Foundry lacks a suitable model. The connection has to offer Claude Opus 4.7 or later, or Claude Sonnet 5 or later, and it has to do so under a model ID that Outlook accepts. A connection limited to older generations doesn't qualify, since Claude for Outlook on third-party platforms leaves those models out.